**I've been pasting survey rows into the prompt as text. Can Claude work on the actual file with code?**

Yes, in three steps: upload the file with the Files API, point to it with a `container_upload` content block, and include the code execution tool in the request. With the Python SDK:

```python
from pathlib import Path
import anthropic

client = anthropic.Anthropic()
file_object = client.files.upload(file=Path("data.csv"))

response = client.messages.create(
    model="claude-opus-5-6",
    max_tokens=4096,
    messages=[{
        "role": "user",
        "content": [
            {"type": "text", "text": "Summarize the survey answers in this CSV"},
            {"type": "container_upload", "file_id": file_object.id},
        ],
    }],
    tools=[{"type": "code_execution_20250825", "name": "code_execution"}],
)
```

The user message content becomes a list. The text block carries your instruction, and the `container_upload` block beside it takes the uploaded object's `id` as its `file_id`.